**`claude --debug=mcp` and skipped combinator tools**

The `claude --debug=mcp` log records why Claude Code skipped a Model Context Protocol (MCP) tool whose input schema has `anyOf`, `oneOf`, or `allOf` at its root. Normally Claude Code merges the properties of those branches into one object so that the tool stays available. It skips the tool instead in two situations: when it can't produce a schema that the Claude API accepts, and when feature flag fetching is on but the flags haven't arrived.